Telling the organization owner is what a Claude for Government user should do when messages are blocked by an organization-level limit. What restores access depends on the cause. Anthropic adding credits to the account fixes a spent shared credit balance, the balance that organizations also draw from on a self-managed seat tier. Waiting for a reset, or having a tenant administrator raise the amount, fixes the other cause, a reached spend cap.